Encrypting all communications and maintaining physical logs are two examples of impractical, onerous demands that a non-disclosure agreement should not place on the party receiving information. What is expected instead is reasonable care (or at least the care used for that party's own confidential information), use confined to the stated purpose, and disclosure only to people who need to know and are bound by similar obligations. These expectations form the "Obligations of Receiving Party" criterion in triage-nda, a skill in the Legal plugin Anthropic publishes in its anthropics/knowledge-work-plugins GitHub repository.